**Our internal dashboard already gets tokens from our identity provider. I'd love to reuse them against our self-hosted Claude Managed Agents server. Is that possible, and is there a catch?**

It is possible. Each entry of `auth.issuers`, the list of OpenID Connect issuers that a self-hosted Claude Managed Agents server trusts, has a required `audiences` field. It holds the values that a token's `aud` claim can carry. Put the dashboard's client ID in that list, and the server accepts the tokens that the dashboard already holds.

The catch is that the server accepts such a token from anyone who holds one. If the dashboard also sends its tokens to another service, that service could present them to your server. List an application's client ID only when its tokens go nowhere else.